Which log shows Skills API requests depends on the cloud platform that serves Claude, and in each case it has to be turned on. A team on Claude Platform on AWS enables AWS CloudTrail data events. A team on Claude Models on Google Cloud (Anthropic managed) enables Data Access logs in Cloud Audit Logs, but a Skill change that someone makes in the Claude Console may not show up there. For Console actions, that team turns on the Compliance API and reads its Activity Feed.